**Q: How do I recognize a Zoom Meeting SDK error that comes from the account's features or standing?**

Look for these codes, which the Windows troubleshooting guide in the partner-built Zoom plugin (anthropics/knowledge-work-plugins, SDK v6.7.2.26830) includes in its general network/server error table.

Two concern what the account supports. Code 103024 means the account does not support the requested feature, so verify the account's features. Code 103025 means it does not support call out, so verify the call out feature.

The others concern the account's standing, and the guide's advice for each is to contact support. Code 103039 means the account is in the blacklist, while 102016 or 103014 means the account is restricted.